A departing customer may ask a platform on Claude Platform whether they can revoke Anthropic's permissions now that their user profile is gone and Enterprise Frontier Safeguards (EFS) has ended. They should not do so yet. The customer holds on to their bucket and any key, and Anthropic's access to each one is left as it is. Removal of that access waits until the platform has raised it with its Anthropic account team.